**How to draft a rebalance plan under the `portfolio-rebalance-review` skill**

These are the checks that the `portfolio-rebalance-review` skill, part of Anthropic's Claude for Financial Advisors plugin, gives Claude for preparing a rebalance plan.

1. **Test whether a rebalance is worth drafting.** The skill warns against rebalancing for rebalancing's sake. Drift, meaning movement of the allocation away from its targets, is fine while it stays within bands, and tax costs can exceed the benefit of correcting it. When the call is close, show the breakeven.
2. **Look at money already on the move.** Check pending cash flows before any sell appears in the plan. The skill names contributions, withdrawals and RMDs (required minimum distributions).
3. **Coordinate wash sales.** A wash sale involves selling at a loss and buying the position back close in time. Run the check across every household account for which holdings and tax-lot detail were actually gathered. If some accounts could not be covered, say so.
4. **Write one plan, labeled as a draft.** The buys and sells are for the advisor to review and weigh, and they are not advice. Draft an alternative approach only when the advisor asks for one. Never place an order, because trade execution is outside the skill.
5. **Add the allocation Before / After.** This comparison follows the plan and needs no save to any platform.
6. **Leave the current-against-proposed comparison as an offer.** It is not part of the standard pass, and it runs when the advisor asks. It saves the proposed book to the analytics platform as a portfolio of its own, and the advisor's acceptance of the offer is the agreement to that save.